A developer at a logistics startup keeps a spreadsheet of every agent session her backend starts, pasting in IDs by hand so she can find them later. The spreadsheet is always out of date.

The Claude API can produce that list itself. In the Managed Agents beta, the List Sessions endpoint is `GET /v1/sessions`. It returns sessions as a paginated list, meaning results arrive one page at a time with cursors that lead to neighboring pages. All of its query parameters are optional, so she can call it bare or narrow the results by agent, deployment, memory store, status or creation time.

```bash
curl "https://api.anthropic.com/v1/sessions?limit=20" \
    -H 'anthropic-version: 2026-10-21' \
    -H 'anthropic-beta: managed-agents-2026-04-01' \
    -H "Authorization: Bearer $ANTHROPIC_API_KEY"
```

Archived sessions stay out of the results unless she adds `include_archived=true`.